An agency maintains chatbots for a dozen clients, each on a different Claude model. The lead developer wants one shared routine that catches a declined request and resends it elsewhere, and she needs to know which clients it can cover.

Retrying a refused request on another model from application code means detecting `stop_reason: "refusal"` in the Claude API response and sending the request to a second model. Twelve models support it:

- Fable: `claude-fable-5-2`, `claude-fable-5-1`, `claude-fable-5`
- Mythos: `claude-mythos-5-2`, `claude-mythos-5-1`, `claude-mythos-5`
- Opus: `claude-opus-5-6`, `claude-opus-5-5`, `claude-opus-5`
- Sonnet: `claude-sonnet-5-6`, `claude-sonnet-5-5`
- Haiku: `claude-haiku-5-5`

She can compare each client's model ID with this list. Clients on Claude Haiku 5.5 depend on the routine in particular, because that model has no server-side fallback.